Each season a sports-results aggregator signs another league, and each league brings a data feed with its own login. The spreadsheet now shows 18 logins in use and four more arriving in spring. The developer hopes that MCP logins and plain API keys have separate allowances.

They do not. A vault, the credential store in Claude Managed Agents, holds a maximum of 20 credentials, and the limit applies to all credential types. MCP credentials and `environment_variable` credentials count toward the same 20. Her vault has room for two of the four new leagues, and 22 will not fit.

She can create additional vaults and group the logins, for instance by sport. The grouping needs deciding ahead of each run, because vaults are attached through `vault_ids` when a session is created and session update rejects that field.